**I've always treated tokenization as plumbing that changes nothing about a language model except the counts. Am I wrong?**

You are missing part of the picture. Tokenization is how text gets divided into tokens, the smallest units a language model such as Claude processes, and the method chosen can affect three things: the model's performance, the size of its vocabulary, and its ability to handle out-of-vocabulary words. Counts can shift as well. On Claude, the newer tokenizer used by Claude 4.7 and later models and Claude Mythos Preview produces approximately 30 percent more tokens for the same text than earlier models, so check exact numbers with token counting on the model you intend to use.